How small can a developer keep the active context of a Claude Messages API chat that is summarized automatically? Summarizing can be set to begin earlier than the default of 150,000 input tokens, but there is a floor: nothing under 50,000 is allowed, so 30,000 is out of range while 80,000 fits. Compaction starts when input tokens reach the chosen number. The setting is the `trigger` field on the `compact_20260112` edit, which enables threshold compaction, a beta feature that needs the `compact-2026-01-12` header.